A failed migration of a personal Claude account to a Team or Enterprise organization should first be retried. If the second attempt also fails, the next step is contacting Support. While the problem is unresolved, avoid "Start fresh," the option that closes the personal account without moving anything, because content that hasn't yet reached the organization would then never move.